**Q: I run IT for our laptops. Everything I've seen for Claude Desktop extensions is tied to the organization's settings. Is there anything I can enforce on the machine itself?**

Yes, device keys do that. They're one of the four controls that organizations have over desktop extensions, the local MCP servers that members install in Claude Desktop, and an IT administrator sets them. On a given computer, device keys can turn extensions off, turn the extension directory off, or stop members from installing unsigned extensions.

You can combine them with the other controls: uploads, the allowlist, and Block all (Enterprise, beta). Don't rely on the allowlist alone to control what runs on a computer. When extensions must be off on a machine, set a device key.